School-bus routes in one district are adjusted by an agent that works a desktop mapping program. The developer wrote the environment that carries out Claude's actions himself, and he never added a way to magnify part of the screen. He is now moving the agent to Claude Haiku 5.5 and wonders whether that gap matters.

It does need attention. Claude Haiku 5.5 supports computer use through the `computer_toolset_20260801` toolset, and zoom is on by default in that toolset. Declaring the toolset with nothing else leaves zoom enabled, even though his environment can't perform it. An environment that doesn't implement zoom should switch it off by adding a `configs` setting:

```json
{
  "type": "computer_toolset_20260801",
  "configs": {"zoom": {"enabled": false}}
}
```

Developers whose environments do implement zoom can leave the setting out of their Messages API requests and keep the default.